# Troubleshooting Questions for the Claude API's Beta Messages API

**Why did adding a `fallbacks` list produce a 400 error?**
The `fallbacks` parameter on `/v1/messages` asks the server to retry on substitute models when the requested model declines for policy reasons. Some models don't support this feature, and on those models a list of fallback models returns a 400 error.

**The request set `fallbacks` to `"default"` and still came back declined. Why?**
The string `"default"` requests the server-defined default fallback configuration of the requested model. If that model doesn't support fallbacks, the request runs on it alone, and a decline stands.

**Why was a fallback entry rejected?**
An entry, typed `BetaFallbackParam`, must include `model` and may include `max_tokens`, `thinking`, `output_config` and `speed`. A key outside that set is rejected at parse time. The four overrides affect only that attempt, and they are validated as though the request had gone to the entry's `model`.

**How can incomplete prompt-cache reuse be explained?**
`BetaDiagnosticsParam` currently carries a previous response id for prompt-cache divergence reporting. `BetaDiagnostics` gives the request-level reason that the cache could not fully reuse the prefix of the request named by `diagnostics.previous_message_id`.

**Where is the token count from before context management?**
It is in `original_input_tokens`, a number field of `BetaCountTokensContextManagementResponse`, which gives the original count before context management was applied.